**Writing a runbook for IP allowlist lockouts in our Claude organization. What order should people try things in?**

Use these four steps for the IP allowlist (in beta):

1. Connect to a listed office network or VPN and click **Try again**. Reload the page if that button isn't shown.
2. Ask an admin or owner who is on a listed network to add your address.
3. If you're an admin or owner and the "access this settings page from any IP address" checkbox is selected, open the settings page and fix the list yourself.
4. If no admin or owner can reach the page, ask Anthropic support (support.claude.com) to turn the allowlist off.

In Claude Enterprise, read "admin or owner" as owner or primary owner, since admins there can't change the list.